**We stayed on Claude Haiku 4.5 for bulk classification batches because the older Haiku has to be the cheaper one. Right?**

That belief is backwards on per-token rates. Through the Message Batches API, Claude Haiku 4.5 costs $0.50 / MTok for input and $2.50 / MTok for output, where MTok is one million tokens. Claude Haiku 5.5 has two batch tiers, and both are lower. Prompts up to 100,000 tokens cost $0.05 / MTok input and $0.25 / MTok output, one tenth of the Haiku 4.5 rate. Prompts over 100,000 tokens cost $0.25 / MTok input and $1.25 / MTok output, which is half the Haiku 4.5 rate. Whichever side of that threshold your prompts land on, Haiku 4.5 has the higher batch price per token.